**Q: I pointed Claude Desktop at our company's LLM gateway and never typed in a single model name, yet the picker is already populated. Where did those come from? And why are our non-Claude models missing?**

They came from your gateway. When Claude Desktop on third-party (3P) uses an LLM gateway as its inference provider and the `inferenceModels` setting is unset, the app calls the gateway's `GET /v1/models` endpoint and builds the model picker from the response. This is called model discovery. The app filters that response and displays only the models whose IDs are recognizably Claude, which explains why your other models don't appear.